Elena, a tech lead, has a linked series of Claude Code skills that checks her own changes well. Her teammates' pull requests often skip it because they forget. She is also still tweaking the series every few days.

Delba de Oliveira's article on Claude Code verification loops covers both points. Once a chain (skills that each call the next) is solid for your own changes, the same procedure can run on every PR. A teammate's change then passes the same gates, with the same skills, rubrics and standards, whether or not they remembered to invoke the chain. A GitHub Actions job that invokes Claude with a verification skill runs the same checks on every push or PR.

The timing matters for Elena. De Oliveira advises holding off on PR-wide gates while the chain is still in flux, because every adjustment becomes a team-visible event.